Before handing a municipal parks MCP server to his successor, Esteban wants to confirm that each tool is declared fully. Some have only a description, and he cannot recall what else belongs there.

The implementation quality checklist in the mcp-builder skill's Node/TypeScript guide, from Anthropic's anthropics/skills repository and meant for projects already on SDK v1, asks that the most important and valuable tools be implemented. Every tool must be registered with `registerTool` and include `title`, `description`, `inputSchema` and `annotations`. Four annotations must be set correctly: `readOnlyHint`, `destructiveHint`, `idempotentHint` and `openWorldHint`. The guide's user search tool shows the full shape:

```typescript
server.registerTool(
  "example_search_users",
  {
    title: "Search Example Users",
    description: `[Full description as shown above]`,
    inputSchema: UserSearchInputSchema,
    annotations: {
      readOnlyHint: true,
      destructiveHint: false,
      idempotentHint: true,
      openWorldHint: true
    }
  },
  async (params: UserSearchInput) => {
    // Implementation as shown above
  }
);
```

The description and handler body here are placeholders, and `UserSearchInputSchema` is a Zod schema.